**Side by side: what the name `MessageParam` still does in PHP and Ruby**

For Claude API version `2026-10-21`, both the PHP SDK and v2 of the Ruby SDK replace one message class with three: `UserMessageParam`, `AssistantMessageParam`, and `SystemMessageParam`. The old name survives in each language, but in a reduced capacity.

**As a factory, it works in both.** PHP's `MessageParam::with()` and `BetaMessageParam::with()` return whichever class fits `role`. Named arguments are safe. Positional calls must put `role` first now, or move to the role's class, as in `UserMessageParam::with('Hello, Claude')`. Ruby's `Anthropic::MessageParam.new(role: :user, content: "Hello, Claude")` likewise returns the role's class.

**As an instance test, it fails in both.** PHP's `instanceof MessageParam` is false, and Ruby's `message.is_a?(Anthropic::MessageParam)` is `false`.

**The replacement differs.** PHP requires spelling out the classes, since a parameter or return type naming `MessageParam` leads to a `TypeError`:

```php
function send(UserMessageParam|AssistantMessageParam|SystemMessageParam $message): void {}
```

Ruby keeps two matching forms that work with the union name, a `when Anthropic::MessageParam` branch and `grep`:

```ruby
roles = messages.grep(Anthropic::MessageParam).map(&:role)
```

That line calls `role` as a method for a reason. A Ruby instance created with `.new` answers `nil` to `message[:role]` and leaves `:role` out of `to_h`, while `message.role` returns the value.

**Plain data is the stable case.** Ruby messages written as hashes need no edits, and PHP messages written as arrays keep their shape, including the `'role'` key. The beta unions, `Anthropic::Beta::BetaMessageParam` in Ruby and `BetaMessageParam` in PHP, are split by role in the same manner.